**Travel app, Swift. I want a city and a number of days from Claude as typed properties. How?**

Describe the shape as a struct and ask for that type. Claude for Foundation Models, a beta package for Apple's Foundation Models framework on the OS 27 betas, supports the framework's guided generation: `@Generable` marks the type, and `@Guide` explains each property.

```swift
@Generable
struct Trip {
  @Guide(description: "Destination city") var destination: String
  @Guide(description: "Length in days") var days: Int
}

let response = try await session.respond(to: "Plan a trip to Tokyo.", generating: Trip.self)
print(response.content.days)
```

Here `response.content` is a `Trip`, which Claude fills in through structured outputs. The chosen model's capabilities must include structured output. All compiled-in `ClaudeModel` constants do; with a model that lacks it, the package throws `LanguageModelError.unsupportedGenerationGuide`.